**Q: I'm new to the Model Context Protocol (MCP) and writing my first server in Rust. Do my tools just send back a string?**

They can send more than a string. In the Rust weather server example, built on the `rmcp` crate (the MCP SDK for Rust), each tool returns human-readable text and also structured content, which is JSON data describing the same result. You define Rust types that describe that JSON. The example's `get_forecast` tool, for instance, describes each forecast period with this struct:

```rust
#[derive(Debug, Serialize, JsonSchema)]
pub struct Period {
    name: String,
    temperature: i32,
    temperature_unit: String,
    wind_speed: String,
    wind_direction: String,
    detailed_forecast: String,
}
```

Both tools in the example, `get_alerts` and `get_forecast`, follow this pattern and return the text and the structured data together.